Claude Cowork divides a task between the user and Claude. The user describes three things: the goal, the desired outcome and the cadence. Claude then lays out the steps and does the work. In its June 5, 2026 article on the knowledge work agent, Anthropic says Claude does this while "ensuring that you're along every step of the way."